**Q: What happens if the legal research tool turns up almost nothing during a claude-for-legal IP clause review? I worry about gaps getting quietly papered over.**

The `/ip-clause-review` skill in Anthropic's ip-legal plugin has a rule for this called "No silent supplement." If the configured legal research tool returns few or no results for a rule the memo needs, Claude is told to report what was found and stop. It must not fill the gap from web search or model knowledge without asking. It offers four options:

1. Broaden the search query.
2. Try a different research tool.
3. Search the web, with results tagged `[web search — verify]` and checked against a primary source before anyone relies on them.
4. Flag the point as unverified and stop.

A lawyer decides whether to accept lower-confidence sources.